**What can overrule the status code in a Python retry decision?**

Normally the kind of failure tells the Anthropic Python SDK whether to try again. Connection errors and timeouts qualify by default, as do responses with a 5xx server error, 429 Too Many Requests, 409 Conflict or 408 Request Timeout. A response can override this with a header set to `true` or `false`. A 408 marked `false`, for example, is not retried even though 408 is on the default list. The header that takes precedence over the status is `x-should-retry`.